Two questions at most can go to a prose-answering platform when Claude reads it inline: an opening question that lists all the fields, and a single follow-up restricted to whatever was omitted. The follow-up is allowed only on a session or conversation id that the first answer returned. Claude may not open a fresh conversation, put two questions at once in one conversation, or follow up twice, and anything unanswered after that is treated as not available. A platform's provider file can override the call count. These limits are set by the alts-brief skill of Anthropic's Claude for Financial Advisors plugin.